# Review rubric for latency proposals on a Claude API service

Reviewers apply these questions to any proposal that claims to make the service faster or feel faster.

**Where did the idea come from?** For something newly released, the author should cite either the Claude Platform features overview page or a release notes entry. The release notes entries worth searching are those dated since the release of the model that the service currently runs.

**What is the mechanism?** A new feature, model or setting earns a test if it could do at least one of five things: reduce the number of calls, shorten time to first token (TTFT), cut output tokens, make output faster, or reduce time spent outside the model.

**Which kind of lever is it?** The author places it by what it changes: a request and display setting, a loop and output change, or a tradeoff that gives up dollars, capability or answers for seconds. An unclassified proposal goes back.

**If it touches thinking display, which output does it select?** The `display` field on the request's thinking configuration determines what streams while Claude thinks. The proposal must say whether it wants nothing readable, a readable summary, or the short progress notes between tool calls that only some models write.

**Is the headline number the right one?** For streaming and thinking-display changes, the lead metric is the time until the user first sees anything. Time to first text and time to finish appear beside it as secondary figures.

**Has it passed the eval?** Being new confers no standing. Until the proposal clears the same eval as the established levers, the reviewer marks it "candidate".